# Troubleshooting List projects in the Compliance API

These entries cover surprising results from `GET /v1/compliance/apps/projects`, the endpoint of Claude's Compliance API that lists project metadata.

**A new project never appeared in a polling job.**
The job probably sets `created_at.gte` or `created_at.gt` to the latest timestamp it has seen. Newly created projects can land behind ones already returned. Begin each window well before the previous poll started, then deduplicate by `id`.

**A project is missing even with overlapping windows.**
Projects can also join the list with earlier timestamps. Repeat the request with the time filters removed to include them.

**`user` is null.**
This field normally holds the creator's tagged `id` and `email_address`. Null means that the creator's account has been deleted, or that the creator is no longer a member of any organization the key may read.

**An organization member cannot reach a listed project.**
Check `is_private`. When it is true, only the creator and specified collaborators have access. When it is false, all organization members can see the project.

**A listed project has a timestamp in `deleted_at`.**
That value is the time at which an end user deleted the project. Otherwise the field is null.

**`updated_at` stays still although sessions are busy.**
Look at `is_coordinated`, which is true when a project's conversations are remote sessions and false when they are chats. For a coordinated project, session messages do not move `updated_at`, and only a change to the project's own record does. Such a project also always shows `is_private` as true and `deleted_at` as null.